The head of customer support at a hotel group has proposed an AI assistant for guest emails, and counsel has been asked for a written view on whether it should go ahead and on what terms. Counsel wants a repeatable method instead of a memo drafted from a blank page.

In AI Governance Legal, a Claude marketplace plugin, the `aia-generation` skill runs an AI impact assessment (AIA). The assessment has five parts:

1. Structured intake.
2. Risk analysis.
3. Regulatory classification for each regime in scope.
4. A policy consistency diff, which compares the proposal with the AI policy.
5. A recommendation with conditions.

The fifth part supplies what the support head asked for, a recommendation together with the conditions attached to it. The earlier parts record the risks, the classification per regime and the fit with policy.